**Reporting gateway spend over a date range**

To see how much was spent through a Claude apps gateway over a stretch of time, an administrator can request a report covering at most 31 days, with amounts given in USD cents. The start of the range must be supplied as a `starting_at` timestamp. Further parameters are `ending_at`, `time_bucket_width`, `group_by[]`, `actor_ids[]`, `rbac_group_ids[]`, `order_by`, `order`, `limit`, and `page`. The gateway has to be on v2.1.317 or later. The admin endpoint is `GET /v1/organizations/analytics/cost`.